# How to diagnose a failed send to a Claude Code cloud session

You can message a Claude Code cloud session, one that runs on cloud infrastructure, from your terminal:

```bash
claude -p "your message" --cloud <session-id>
```

When that fails, work through these checks.

1. **Find the reason text.** Errors from `--cloud <session-id>` begin with the prefix `Error: `, whether or not you passed `-p`. If delivery failed, the line has the form `failed to send message to cloud session <id>: <reason>`.

2. **Look for a provider name.** `Cloud sessions aren't available with <provider>.` tells you Claude Code is set up for a third-party provider. The name is the label from your configuration, for instance `Amazon Bedrock` or `Google Vertex AI`. Remove that provider's configuration and sign in with an Anthropic account. For Bedrock, that can look like this:

   ```bash
   unset CLAUDE_CODE_USE_BEDROCK
   claude auth login
   ```

3. **Separate an unfinished policy load from a failed one.** Claude Code will not presume that your organization allows cloud sessions. If it has not finished loading the organization's policy, it refuses with `Couldn't verify your organization's policy for cloud sessions. Check your network connection and try again.`, and you check your connection and retry. If loading failed, the message starts with `Cloud sessions aren't available:` and continues with a cause, which is what you act on.

4. **Check for `--fork-session`.** A cloud session cannot be forked with that flag. The error `--fork-session can't fork a cloud session, so nothing was opened or sent.` confirms that your message never went out. Run the command at the top of this page again with the flag left off.